When the kitchen runs out of a dish, a restaurant's ordering chatbot has to pass Claude a new instruction in the middle of a conversation. The C# developer planned to append it the moment the kitchen reports the change, which is often just after the assistant's last reply.

That position breaks the placement rule. In the Anthropic C# SDK, a mid-conversation instruction is a `SystemMessageParam` (`BetaSystemMessageParam` on the beta path), and it belongs in `Messages` directly after a user message. It must then be the final entry or have an assistant turn after it. So the bot holds the instruction until the diner's next message, adds that message, and adds the instruction behind it. The top-level `System` value stays the same.

```csharp
// messages is the List<MessageParam> history, ending with an assistant turn
messages.Add(new UserMessageParam { Content = "What fish do you recommend?" });
messages.Add(new SystemMessageParam { Content = "The salmon is sold out. Do not offer it." });
```